Every request in Marcus's hobby chat script begins with the same pasted sentence telling Claude what role to play, glued onto the front of the user's question. He would like to keep such settings apart from the question itself.

In the Claude Agent SDK for Python, settings travel in a `ClaudeAgentOptions` object. Marcus builds the object once and hands it to `query()`, the async function for querying Claude Code, through the `options` argument:

```python
import anyio
from claude_agent_sdk import query, ClaudeAgentOptions

options = ClaudeAgentOptions(
    system_prompt="You are a helpful assistant",
    max_turns=1
)

async def main():
    async for message in query(prompt="Tell me a joke", options=options):
        print(message)

anyio.run(main)
```

The role sentence now sits in `system_prompt`, `max_turns` is set to 1 beside it, and `prompt` holds only the request.